An office manager at a law firm is responsible for answering colleagues who ask for a higher Claude spending cap. She wants to see the newest asks first, open one to read it, and then say yes or no.

The Claude API's beta Organization API exposes spend limit increase requests through these endpoints:

```
GET  /v1/organizations/spend_limit_increase_requests
GET  /v1/organizations/spend_limit_increase_requests/{spend_limit_increase_request_id}
POST /v1/organizations/spend_limit_increase_requests/{spend_limit_increase_request_id}/approve
POST /v1/organizations/spend_limit_increase_requests/{spend_limit_increase_request_id}/deny
```

The list call returns requests with the most recent first, which matches her preferred order. The second call retrieves a single request by its ID. To decide, she sends a `POST` to that request's path with `/approve` or `/deny` appended. Both actions are described as applying to a pending request, one that still awaits a decision.